**I forwarded port 6274 from my remote dev box and the MCP Inspector loads. Is that the only port I need for testing MCP Apps?**

No. The Apps tab of the MCP Inspector web client, which renders MCP Apps (tools that carry UI), uses up to two more listeners:

- The sandbox listens on `6275` by default. Change it with `MCP_SANDBOX_PORT`.
- The app origin listens on `6278` by default. Change it with `MCP_APP_ORIGIN_PORT`. This third listener serves the document of any app whose UI resource declares `_meta.ui.domain`.

Expose or forward both of them along with the web port. With default settings that means `6274`, `6275`, and `6278`; if you set either variable, forward the port you chose instead.